**Q: Sanity connector for Claude: what day-to-day jobs is it meant for?**

Its Claude marketplace listing names four jobs for working with existing content: running content audits, updating documents, coordinating releases, and finding anything across your Sanity projects. The wording there is "Run content audits, update documents, coordinate releases, and find anything across your projects." All of this is done directly from Claude. The connector's tool list includes names that fit these jobs, among them `query_documents`, `patch_document_from_markdown`, `publish_documents` and `list_projects`. Beyond existing content, the listing also says that the connector can set up entirely new Sanity projects through chat.